**Q: I heard Claude's older artifacts were shut off. I built a few in early 2026. Are they dead?**

They still work. An artifact made in a Claude chat before September 16, 2026 is called a legacy artifact. Legacy artifacts keep functioning, and you can still publish and share them. The one restriction is that you can't create new legacy artifacts.

To get content out of one, look at the controls along the top of the artifact panel. They let you view the code, copy the content, or download it. This differs from artifacts made from a template, such as Docs or Slides, which use an "Export" button.